**A colleague and I both use Paycor but have different roles. If we each connect Paycor WISE Assistant to Claude, I assume we might not get the same answers or be able to do the same things. Correct?**

That's right. The Claude marketplace listing for the Paycor WISE Assistant plugin says, under the heading "Maintain appropriate controls," that responses and available actions reflect the user's Paycor account and role, permissions, company configuration, and enabled services. Since role and permissions are among those factors, two people with different roles may see different results. Company configuration and the set of enabled services also shape what the plugin returns in Claude and which actions it makes available.